The `mcp_oauth` credential, used with a refresh token, is the option to prefer for a vault credential in the Anthropic Terraform provider (beta). The preference has a condition: the service must support OAuth. Where it does, choose `mcp_oauth` over a long-lived static token when configuring the `anthropic_beta_vault_credential` for an agent's MCP server.